Funnel, the marketing analytics plugin for Claude, names eight platforms in its claude.com marketplace listing: Google Ads, Facebook Ads (Meta), TikTok Ads, LinkedIn Ads, Google Analytics, Microsoft Advertising (Bing Ads), Shopify and HubSpot. Coverage goes beyond those eight, since the listing adds "600+ other platforms" after them. All of them are covered by one integration, according to the listing.